**Example `install-plugin` link for the `code-review` plugin**

The following `install-plugin` URL for the Claude Code VS Code extension points to the `code-review` plugin in Anthropic's official marketplace, `anthropics/claude-plugins-official`:

```text
vscode://anthropic.claude-code/install-plugin?plugin=code-review&marketplace=anthropics/claude-plugins-official
```

It works as a template. To link to a different plugin, replace the `plugin` value with that plugin's name as its marketplace lists it, and replace the `marketplace` value with that marketplace's source. Opening the result takes the recipient to the plugin's scope choice in the plugins dialog.